Swapping one piece of text for another in a file, in Anthropic's beta Managed Agents API, requires by default that the text being replaced appear exactly once. To change all occurrences, the call adds `replace_all` with the value true, which lifts the unique-match requirement. The file, the original substring and the replacement go in `file_path`, `old_string` and `new_string`, the inputs of the `edit` tool in the `agent_toolset_20260401` toolset.

```json
{
  "file_path": "main.go",
  "old_string": "oldName",
  "new_string": "newName",
  "replace_all": true
}
```